`parent_claude_artifact_folder_id` and `previous_parent_claude_artifact_folder_id` give the destination and origin of a `claude_artifact_moved` activity in the Compliance API feed (`GET /v1/compliance/activities`). Each holds a tagged folder ID of the form `cfld_...`. The first names the folder the Claude artifact was in after the move and is absent when the artifact ended up in no folder. The second names the folder before the move and is absent either when there was none or when it could not be determined.